When an offer letter cannot get into DocuSign through the browser, whether the service is unavailable or any step of the flow breaks, email is the next route. Claude prepares a message in Gmail or Microsoft 365, whichever mail connector is connected, attaches the letter and notes that it needs a manual upload to DocuSign. The approval requirement stays as strict as on the main path, so the user sees the draft before anything is sent. Anthropic's job-post-builder skill, in the Small Business plugin, prescribes this fallback.